The CloudFormation stack and the Terraform setup file for Enterprise Frontier Safeguards (beta) customer-owned storage on Amazon S3 each create more than the bucket and its KMS key. The same stack deploy or Terraform apply also creates all seven IAM roles that give Anthropic access to the bucket. After either one succeeds, the step for creating the roles needs no further command. The file and its commands come from the **Create in AWS** step in the Claude Console.